Reading one of Anthropic's sample Security posture rules means sorting out where each name comes from, since the queries belong to no specific query language. Most names, like `status` or `created_at`, are fields of the Compliance API Activity Feed. Names for lists and aliases, such as `allowed_user_ids`, are yours to define. One more name covers the moment that you stored an activity. The feed has no field by that name; the samples simply call the time `stored_at`.